The `/pdf-viewer:annotate` command of Anthropic's PDF Viewer plugin has a default workflow, described as AI-driven, made up of seven steps. In order they are Open, Understand, Propose, Apply, Review, Iterate and Finish. Claude is told to open the PDF, read its content, describe the planned annotations, apply them once the user approves, show the result, repeat for the next section, and close with a reminder about downloading the annotated file.